**New to this. After I install Lua LSP in Claude Code, I have to start the language server myself each time, don't I?**

You don't. Once the Lua LSP plugin is installed, the language server activates automatically when you are working with `.lua` files. The server in question is the Lua Language Server, which the plugin integrates with Claude Code to provide code assistance for Lua development. Two conditions apply to that automatic behavior: the plugin has to be installed first, and the work has to involve `.lua` files. From there, you ask Claude for help with your Lua code, and it uses the server for completions, error detection and navigation.